A museum's web developer, Tomás, checks his visitor question bot by matching its replies word for word against approved answers. Nearly every reply fails, including the good ones that are simply phrased differently or a little longer.

Grading by a model, as in the Claude Cookbook guide "Retrieval augmented generation" (July 2, 2024), suits him better. In that guide's recorded run, Claude 3.5 Sonnet acted as judge and marked a generated answer correct when it preserved the substance of the reference answer. Rewording did not count against it. Neither did extra detail, provided nothing contradicted the reference and no critical information was missing. For example, an answer that added exact launch dates where the reference gave only months still passed, because the order and timing matched.

Tomás can have a judge model compare each reply with its approved answer on those same terms.